A Java application may need more than the bare fact that a Claude API request was refused. When the stop reason is `Optional.of(StopReason.REFUSAL)`, the response carries structured details with a category and an explanation, each exposed as an Optional. The Claude Java SDK provides these through `response.stopDetails()`.

```java
if (response.stopReason().equals(Optional.of(StopReason.REFUSAL))) {
    response.stopDetails().ifPresent(details -> {
        details.category().ifPresent(System.out::println);
        details.explanation().ifPresent(System.out::println);
    });
}
```